**Choosing between two skill versions that both pass every assertion**

An old and a new version of an Agent Skill can each pass all of an eval's assertions while their outputs differ significantly in organization, formatting, usability and polish. To compare those holistic qualities, show the two outputs to an LLM judge, hide their origin, and let it score them on its own rubric. Hiding the origin removes bias about which version "should" win. This technique, used alongside assertion grading, is called blind comparison.